Commercial significance is why one handoff stands out under the approval rule of the Claude for Manufacturing plugin. The rule has a contract record who approved it and when, wherever a chain gates before a handoff, so that a draft can be told apart from an approved determination. According to the contracts README in anthropics/claude-plugins-official, the contract for which this matters most is the supplier-caused flag, which passes from `root-cause-capa` to `supplier-quote-request`.